# Questions and answers: why Claude Tag didn't reply in Slack

**A partner from another company is in our group DM. Which setting lets Claude answer?**
None does. Claude Tag doesn't answer in a group DM (a Slack direct message among several people) that includes someone from another company through Slack Connect.

**Everyone in the group DM is in our Enterprise Grid. Why is Claude quiet?**
Check whether the participants share a workspace. On Enterprise Grid, Claude doesn't answer a group DM whose members have none in common.

**Claude posted a guest notice in our group DM. What caused it?**
A Slack guest is in the conversation and the guest policy is at its default. Outside Enterprise Grid, Claude follows **How should Claude work in channels with guests** on the workspace's page or the **Slack** page. **Restrict** produces the notice, **Channel only** lets Claude run with channel-only access, and **Full access** lets it answer.

**No group DM in our workspace gets a response. What should we check?**
Look at the workspace's **Claude Tag version**. **Legacy (disabled)** blocks group DM replies, and the value may be inherited from the **Slack** page even if nobody set it on the workspace. Open the workspace's page under **Claude's access > Channels** and select **New** on the **Advanced** tab.

**We used the earlier Claude in Slack app, and channels react differently to `@Claude`. Why?**
Channels where Legacy is still in effect never get an answer, and the first matching case sets the reaction. Slack Connect channels get no reply. Channels shared across workspaces in your Enterprise Grid get a notice that Claude can't respond. Channels with a guest get the guest notice, except where the guest setting is **Full access**. All remaining channels get the retirement notice.